**`depth` in List Memories (Amazon Bedrock)**

`depth` is an optional numeric query parameter of List Memories in the Claude API beta on Amazon Bedrock. It sets how far below `path_prefix` (the path filter) the listing goes. The default, `0`, lists every memory below the prefix. The maximum, `1`, lists only the direct children and groups deeper memories into `memory_prefix` items.

```
GET /anthropic/v1/memory_stores/{memory_store_id}/memories?path_prefix=/notes/&depth=1
```